Asset class, wallet and account details have to be retrieved from Tres Finance before approved ERP rules are applied. Three field groups are requested from the `erp(limit: 1)` GraphQL query: `assetClassNames { id name symbol isVerified assetClassId }`, `wallets { id address name parentPlatform }` and `allAccounts { name value type }`. This is called enrichment data, and fetching it precedes the `upsertRule` calls in Step 7 of `tres-erp-rule-suggestions`, a skill in the TRES Finance plugin for Claude Code.